# Glossary: terms for running a Claude Enterprise MCP tunnel in more than one place

**Install.** One copy of the tunnel stack on a cluster (deployed with Helm) or a host (run with Docker Compose). A single Claude Enterprise MCP tunnel can have several installs. Spreading them over several clusters or hosts lets the tunnel keep serving when one cluster or host stops.

**Tunnel client.** The component that receives a request for the tunnel. Any connected tunnel client can receive it, so with two installs a request can land on either one. Two obligations follow: all installs carry the same routes, and each MCP server accepts a request for a session that began through another install.

**Client limit.** No more than three tunnel clients run across all installs combined. Each Helm pod counts as one, and so does each Docker Compose host.

**`gateway.replicaCount`.** The Helm value, chosen per cluster, that you set with the client limit in mind. Its default is 2.

**First host.** On Docker Compose, the host that was set up before the others. It ran the setup component, unless you use your own server certificate.

**Added host.** A Docker Compose host that joins an existing tunnel and runs one tunnel client. It uses the first host's server certificate and certificate authority (CA). Don't run setup or schedule renewal on it.

**Research preview tunnel.** A tunnel whose page in claude.ai shows a **Beta** badge or **Beta token**, or has no **Connect tokens** section. If yours fits that description, read the "Upgrading from research preview" guidance before you run it on several clusters or hosts.